A localisation service runs multi-stage agent jobs for translating product catalogues, and customers want a progress tracker. The developer currently infers the stage from keywords in the agent's text, which breaks whenever the wording changes.

When the job is a workflow run in Claude Managed Agents, the `workflow_run.*` events supply the state. `workflow_run.created` announces a new run. `workflow_run.status_running` and `workflow_run.status_idle` say whether it is running or idle. `workflow_run.phase_started` and `workflow_run.phase_ended` mark the start and end of a phase. `workflow_run.status_ended` says that the run ended, and it carries `result`.

The seventh event, `workflow_run.error`, covers two cases: the server reports an error of a run, or it reports a start that it refused. The tracker's error handling should allow for the second case instead of assuming that the run was under way.